**We run on Claude Console. I assumed anyone could just pull our spend limits from the API. Is that right, and what order do they come back in?**

Not quite. For Claude Console organizations, listing limits through the Claude API's beta endpoint `GET /v1/organizations/spend_limits` is in an early access preview. To get in, contact your Anthropic account team and request access. Requests also need the header `anthropic-beta: spend-limit-reads-2026-09-26`.

A Console organization's limits arrive newest first. The list includes any `usage_tier` limit, which is read-only. Claude Enterprise organizations get a different ordering, grouped by scope type, so code written for one organization type shouldn't assume the other's order.